An engineer creates a public Slack channel, invites Claude, and finds that Claude is off there. In an organization that limits Claude Tag to approved channels, this is the intended result. An owner has switched off the organization default, and the `true` values of `enabled` stored on workspaces and unapproved channels were cleared through the Enterprise-only, beta Claude Tag API. The engineer's channel takes its state from that default, which claude.ai calls **Enable Claude Tag in Slack**.